**What does `/claude-api managed-agents-secure` look at? Does it go through my local files, and could it print a key it finds?**

This subcommand of Claude Code's bundled `claude-api` skill starts by fetching the "Secure your Managed Agents deployment" guide. It then reads your Claude Managed Agents (beta) setup: the agent, the agent's recent sessions and scheduled deployments, and the environments and vaults those rely on.

Local files are scanned by default. The skill searches the files in the current folder for text resembling a secret key, and you can tell it to skip that search. When something matches, it lists just the file names.